A solo founder has just shipped her first web app on Vercel and has no visibility into how it behaves once real users arrive. She would rather not work through separate tasks for connecting services, adding tracing code and setting up something to watch it all.

In Claude Code, the Firetiger plugin handles those tasks in a single guided flow with one command:

```
/firetiger:setup
```

The command auto-detects her stack, and the stacks it lists are Vercel, AWS, GCP and Cloudflare. It then connects integrations, instruments her code with OpenTelemetry and creates a monitoring agent. This is the command meant for onboarding a project to Firetiger, so it is the first one she runs. Afterward she can query the resulting traces, logs and metrics with `/firetiger:query`.